**Following the cash forecast through a plan-payroll session**

In the plan-payroll skill of Anthropic's Small Business plugin, the cash forecast is produced once and then carried to the end of the session.

**Before Step 1.** Two arguments are parsed. `--horizon` sets how many days the forecast window covers, with 30, 60 or 90 allowed and `30` as the default. `--payroll-date` is optional and gives the date payroll runs, falling back to the next scheduled pay date.

**Step 1.** Both values go to the cash-flow-snapshot skill, which owns the forecast math, the confidence bands and the CSV fallback. plan-payroll instructs Claude to rebuild none of these. Four things come back: a 30/60/90-day forecast, named risk flags, a summary in chat and an XLSX.

**Step 2.** If the forecast shows a gap and the owner agrees, the invoice-chase skill drafts reminders for overdue invoices.

**Step 3.** The payroll-prep skill takes three inputs, namely the pay period, the roster and the Step 1 cash verdict. Its outputs are a run sheet listing each person, every anomaly tied to the person it belongs to, totals, and the cash required on the pay date. When it reports whether the run clears, it relies on the forecast already in hand plus whatever Step 2 is expected to collect. No second forecast is computed.

**Step 4.** One recap closes the session, and the forecast's verdict leads it. The remaining parts follow in a set order:

1. What reminders were sent and to whom.
2. The projected position if those reminders convert.
3. The staged run: headcount, total hours, total gross, cash leaving the account, pay date and any flags left open.